Priya, a backend developer, wrote a proposal for a new Model Context Protocol (MCP) method, and a working group has just agreed to back it. She wants to know how reviewers will tell that her document has moved from informal comments to formal consideration.

In the MCP Specification Enhancement Proposal (SEP) process, two `Status` values mark those stages, and her sponsor, the person acting on the sponsoring group's behalf, sets both. The sponsor sets `draft` once the SEP has a sponsor and its pull request is ready for review; at that stage people review it informally in PR comments. When the proposal is ready for formal review, the sponsor sets `in-review`, which means the SEP is in the SEP review queue or on the Core Maintainer agenda. Priya asks her sponsor to make each change.